Ranked first among the Claude Messages API's signals for preserved-thinking breaks, `input_transformations` (beta header `thinking-binding-controls-2026-08-01`) is the contract. A break means a replayed thinking block no longer matches the history before it, on models such as Claude Mythos 5.2. Second comes the optional, unpublished `anthropic-thinking-prefix-mismatch` header, and third the 400 text returned when `prefix_mismatch_behavior` is `"error"`. All three confirm and explain a break. Finding it is the job of `prefix_diff.py`, which compares consecutive requests and reads nothing except what your harness sent.